Putting every tool schema into context at the start is unnecessary when a request touches only a few tools, yet altering the tool list mid-session invalidates the prompt cache. The Claude API has a feature that addresses both concerns. Claude searches the available tools, brings in only the schemas that the request needs, and those definitions are added after the existing prefix without replacing anything, so the cache is preserved. The feature is tool search.